The formula-level checks of the `audit-xls` skill, which ships in the earnings-reviewer plugin of Anthropic's anthropics/financial-services repository, go beyond visible error values and run at all audit scopes. They cover pasted-over formulas, meaning cells that look like formulas but hold hardcoded values; circular references, whether intentional or accidental; broken cross-sheet links to cells that moved or were deleted; unit or scale mismatches, such as thousands mixed with millions or percentages stored as whole numbers; and hidden rows or tabs that could contain overrides or stale calculations.